**Q: What are the exact commands to turn off Claude Code's prompt for critical-path `rm` commands? I have both Linux and Windows test VMs.**

Set the variable in the shell, then launch in `bypassPermissions` mode (Claude Code v2.1.311 or later).

macOS, Linux, WSL:

```bash
export CLAUDE_CODE_EVEN_MORE_DANGEROUSLY_SKIP_PERMISSIONS=1
claude --permission-mode bypassPermissions
```

Windows PowerShell:

```powershell
$env:CLAUDE_CODE_EVEN_MORE_DANGEROUSLY_SKIP_PERMISSIONS = "1"
claude --permission-mode bypassPermissions
```

Windows CMD:

```batch
set CLAUDE_CODE_EVEN_MORE_DANGEROUSLY_SKIP_PERMISSIONS=1
claude --permission-mode bypassPermissions
```

After this, Bash `rm` and `rmdir` commands that target critical paths can run with no prompt, including something as destructive as `rm -rf ~`. Do this only in an isolated environment whose contents you can afford to lose.